**Questions and answers: what to check in a test of the async tools tutorial client**

These answers concern the Python SDK tutorial client for async tools in Claude Managed Agents, a beta under the header `managed-agents-2026-04-01`. The client asks an agent on `claude-opus-5-6` to deploy, runs the custom `deploy` tool in the background and requests a release note in the meantime. Two branches of its event loop produce all of the output:

```python
case "agent.message":
    for block in event.content:
        if block.type == "text":
            print(block.text)
case "session.status_idle":
    if event.stop_reason.type != "requires_action":
        print(f"Session idle: {event.stop_reason.type}")
        break
```

**Can a test compare the output with a saved transcript?**
An exact match is a poor check. The text comes from the agent's messages, and neither the wording nor the sequence stays fixed across runs.

**Will the draft and the deploy outcome always be there?**
Usually the messages include both the release note draft and the result of the deploy. That is the typical case and not a guarantee.

**Which line marks the end of the turn?**
`Session idle: end_turn` does. It is the final line, and it appears after the stream delivers a `session.status_idle` event with `end_turn` as its stop reason type.

**Is it enough to check that the last line starts with `Session idle:`?**
No. The condition filters out `requires_action` alone, so any other stop reason gets the same prefix and the same exit. Compare the whole line, and report the stop reason when it differs from `end_turn`.

**Why does `requires_action` never print?**
At that stop reason a call is waiting on the client. The turn is not over, so the loop goes on reading without printing an idle line.